**Q: opus vs fable for extraction in the Claude for Healthcare contracts skill. Numbers?**

The skill's README lists opus at 100% paraphrase recall (finding facts worded in disguised vocabulary) and 91% chain resolution in family mode, where a contract and its amendments are read in one extraction call. Its 500-document sweep took 389 seconds, and 0.2% of documents needed rescue by reader agents. The fable row shows 98% recall, 93% chain resolution, 463 seconds and the same 0.2% rescue rate. So opus led on recall and speed, and fable led on chains. All sweep times came from one 18-core laptop at concurrency 32, and the README says the relative shape is the signal, not the absolute seconds.